A user record with connector calls but zero distinct connectors on the same day is possible in the Claude Enterprise Analytics API. Before December 14, 2026, most connector use in Cowork sessions that run in the cloud is left out of three numbers, and that history stays unrestated. With use unchanged, they can rise on December 14, and `read_call_count` and `write_call_count` can fall because some calls become unclassified, which makes before-and-after totals unfit for comparison. The three are `distinct_connectors_used_count` (user activity, in `cowork_metrics` and `chat_cowork_unified_metrics.sessions`) and each connector's `distinct_user_count` and `unclassified_call_count` (connector usage).